Outcome versus proxy is a distinction that `/claude-api hillclimb` draws when vetting an eval for a Claude-powered app. The eval should score the outcome being improved, not merely a behavior assumed to correlate with it. A behavioral proxy, a stand-in behavior scored in place of the outcome, is acceptable when the real outcome is too expensive to measure every round. Two conditions come with it: the use of the proxy is stated up front, and the winning version is run once on the real eval at the end.